**Minutes Conversation Memory: An Overview**

Minutes Conversation Memory is a plugin in the Claude marketplace on claude.com. Its listing calls it "the private, owned conversation-memory layer for AI." In practice that phrase covers two steps. First, the plugin records, transcribes and searches meetings, voice memos and dictation entirely on the user's own machine. Second, any AI the user connects can recall that material.

The storage format is structured plain markdown, written to this folder:

```
~/meetings/
```

Policy-aware local tools, meaning tools on the user's machine that apply access rules to what an agent may read, expose those files to AI clients. The named clients are Claude Desktop, Claude Code, Codex, Gemini CLI, Cursor, OpenCode and Pi, along with MCP-compatible clients in general. Neither a proprietary SDK nor an API key is required.

The package consists of 34 tools, 11 resources, 6 prompt templates and an interactive MCP App dashboard.

Behind the choice of local markdown is an argument about ownership, which the listing makes in two parts. One concerns custody: when a cloud memory tool gets acquired or subpoenaed, recordings held in Minutes are not that vendor's to hand over. The other concerns longevity: there is "no vendor to outlive," and the listing says that ten years from now the text-search command `grep` will still work on the user's corpus of files.